**Timeline of a 60-turn computer use run that prunes screenshots**

This walkthrough follows an agent on the Claude API that fills in forms through the computer use tool and takes one 1280x720 screenshot per turn. Its model does not have preserved thinking, so pruning (removing older screenshots from the history) is the recommended way to shorten the conversation.

**Before turn 1.** One prompt caching breakpoint, `cache_control`, is placed after the system prompt and tool definitions.

**Turns 1 to 20.** The other three breakpoints sit on the last `tool_result` block of each of the three most recent turns and move forward every turn. When Claude sends several actions in one turn, a batch action, that turn gets a single breakpoint. Extra ones would act as one, yet each would count toward the limit of four. At roughly 1,000–1,800 input tokens per screenshot, twenty images add about 20,000–36,000 tokens.

**Turn 21.** The request now holds more than 20 images, which brings a stricter limit on each image's width and height. Anything at 1920x1080 or smaller fits, so these screenshots pass. Images over the stricter limit should be resized before their first send.

**Turns 25 and 50.** The application removes all but the last three screenshots, following a reasonable default of pruning every 25 turns. Removing one image per turn would invalidate the cache on every turn. The goal is to shorten the history before it reaches the API's limits on image count and request size.

**Variation.** If the screenshots exceeded the stricter width and height limit, a 25-turn interval at one image per turn would be too long. Pruning would then have to run often enough to keep the request at 20 or fewer images.